**Some refusals get retried on another model and some never do. What decides that?**

*New to this. My Claude API requests use `"fallbacks": "default"`.*

The refusal's category is often the reason, in one of two ways. First, server-side fallback (the beta feature behind `server-side-fallback-2026-07-01`) excludes certain categories outright. It never retries those, so the response remains a refusal.

Second, `"default"` depends on a recommended model for the category, and a category might have no recommended model that you can access. That situation has a possible workaround: if the model you requested has permitted fallback models, try replacing `"default"` with a list that names them. Retrieve the model with the beta to see its `allowed_fallback_models`.

To work out which cause applies, read `stop_details` and `usage.iterations` on the refused response.